While debugging a bicycle fitting advisor, a developer notices an unreadable string next to Claude Opus 5.6's reasoning. Riders ask follow-up questions about saddle height, so earlier turns are sent back with each request. His text cleanup function trims and re-encodes every field, and he wonders whether this one can go through it as well.

It cannot. In the Anthropic PHP SDK, an `Anthropic\Messages\ThinkingBlock` carries the reasoning text in `$block->thinking` and an opaque string in `$block->signature`. The signature must be preserved verbatim whenever the thinking block is passed back in a multi-turn conversation, so it bypasses the cleanup and is stored exactly as received.

```php
use Anthropic\Messages\ThinkingBlock;

foreach ($message->content as $block) {
    if ($block instanceof ThinkingBlock) {
        $reasoning = $block->thinking;
        $signature = $block->signature; // keep unchanged
    }
}
```